A wedding-planning service runs a vendor-coordination agent on Claude Managed Agents. To get a prototype working, the developer pasted the florist's and the caterer's access tokens into the first message of every session, and now each new session needs the same copy-and-paste step.

Claude Managed Agents, a beta feature of Claude Platform, has a dedicated place for these secrets: a vault. A vault stores credentials that Anthropic manages on the developer's behalf, so the application no longer carries the tokens from session to session itself.

The setup has three steps. Create the vault with `POST /v1/vaults`. Save each token in it with `POST /v1/vaults/{vault_id}/credentials`. Then attach the vault to the session by passing it in `vault_ids`. With the Python or TypeScript SDK, the first two steps are `client.beta.vaults.create` and `client.beta.vaults.credentials.create`, and the SDK sets the `anthropic-beta: managed-agents-2026-04-01` header.